A newly appointed chief information officer at a retail chain must present a multi-year plan for bringing AI into the company. She needs an order of steps that starts small and grows.

Nomura Research Institute (NRI), the Japanese consulting and IT solutions firm, has developed a three-phase approach to AI adoption, described in Anthropic's case study on NRI. The first phase applies AI to individual business operations. In the second phase, AI is integrated with enterprise-wide systems. The third phase develops AI-native applications. According to the case study, this progression has enabled NRI to deliver measurable improvements to a diverse client base that includes top Japanese companies with global operations. Mapped onto her plan, the sequence would begin with single operations, move to company-wide systems and end with AI-native applications.